A security operations manager whose company calls Claude through AWS wants to know how misuse detection would work day to day: who runs it, where the conversations are kept, and who is told when something is found.

For Enterprise Frontier Safeguards (EFS), Anthropic's offering for detecting sophisticated misuse, the arrangement on Amazon Bedrock is as follows. AWS operates the safeguards. The customer connects its own Amazon S3 bucket, and from then on prompts and responses stay within the AWS boundary, in storage the customer controls. Findings go to the customer's own team. Neither Anthropic nor AWS retains the customer's data. Connecting the bucket is thus her company's step. When Anthropic described this at re:Invent, EFS was in public beta for eligible customers and did not cover Claude Managed Agents sessions.